Webhook revalidation is Zoom's automatic, recurring check of a webhook endpoint. The Zoom plugin's webhook server example, in the partner-built folder of the anthropics/knowledge-work-plugins repository, says that Zoom revalidates endpoints every 72 hours. It also gives the consequence of repeated failure: if revalidation fails 6 consecutive times, Zoom disables the webhook.